The two-person team behind a city bus tracker has agreed on a new rule for their coding helper: it should write tests with its changes. One of them opens the Go setup script and wonders what the request must carry to swap in the new wording.

Their helper is a Claude Managed Agents agent, and its standing instructions are the system prompt. With the Anthropic Go SDK, `client.Beta.Agents.Update` takes an `anthropic.BetaAgentUpdateParams` holding the version being updated and the new value:

```go
updatedAgent, err := client.Beta.Agents.Update(ctx, agent.ID, anthropic.BetaAgentUpdateParams{
    Version: anthropic.Int(agent.Version),
    System:  anthropic.String("You are a helpful coding agent. Always write tests."),
})
```

`Version` is wrapped in `anthropic.Int` and comes from the agent object they already hold. `System` is wrapped in `anthropic.String`. Since this update changes the agent, it produces a new version and leaves the earlier one as it was.